The founder of a skincare label wishes her translations came from someone on staff who already understands the brand's voice, and she asks what an automated tool is even aiming for. Anatole Rozan, co-founder of the Shopify translation platform Reversia, stated his company's aim in those terms. "The goal is that after six months on Reversia, the AI translates as if it were an internal team member who knows your brand inside out," Rozan said. He credited the underlying model for it: "Claude's ability to reason about context, not just words, is what makes that possible." The six-month figure is Rozan's stated goal rather than a measured result. When he said this, in Anthropic's case study of Reversia, the company's primary translation model was Claude Sonnet 4.6.